**Q: I'm writing a typed wrapper around Anthropic's list-API-keys call. What are the top-level fields in the response, and which can be null?**

The Claude API's List API Keys endpoint (`GET /v1/organizations/api_keys`, beta organization reference) returns four top-level fields:

- `data` is an array of `BetaAPIKey` objects, one per key.
- `first_id` is a string or null, holding the first ID in `data`.
- `last_id` is a string or null, holding the last ID in `data`.
- `has_more` is a boolean that says whether more results exist in the requested page direction.

Your types need to allow null for `first_id` and `last_id`. Note also that `has_more` is relative to the direction you asked for: it describes what lies further along that direction, whether you paged forward with `after_id` or backward with `before_id`.